**Troubleshooting: no reasoning shows up between tool calls**

*Symptom.* An agent on the Messages API calls several tools, but you see no thinking after the tool results. You expected interleaved thinking, where Claude can reason again after each result instead of only once at the start of its turn.

*Check the display setting.* Reading the reasoning requires `display` set to `"summarized"`. In Python that is `thinking={"type": "adaptive", "display": "summarized"}`. Confirm too that your code reads thinking blocks from each response in the loop.

*Check the model.* Claude Opus 4.5 (`claude-opus-4-5-20251101`) and Claude Haiku 4.5 (`claude-haiku-4-5-20251001`) need two things to interleave: the deprecated extended thinking and the beta with header `interleaved-thinking-2025-05-14`. The other supported model IDs are `claude-opus-4-6`, `claude-opus-4-7`, `claude-opus-4-8`, `claude-opus-5`, `claude-opus-5-5`, `claude-opus-5-6`, `claude-sonnet-4-6`, `claude-sonnet-5`, `claude-sonnet-5-5`, `claude-sonnet-5-6`, `claude-haiku-5-5`, `claude-fable-5`, `claude-fable-5-1`, `claude-fable-5-2`, `claude-mythos-preview`, `claude-mythos-5`, `claude-mythos-5-1`, and `claude-mythos-5-2`.

*Consider that nothing is wrong.* Interleaving is part of adaptive thinking, which leaves it to Claude to decide when a result calls for further reasoning. A response that goes straight to the next tool call is therefore not, by itself, evidence of a fault.

*The opposite surprise.* Some developers meet the feature when reasoning turns up partway through a loop without their having asked for interleaving. That is normal as well, since the Messages API has it on by default as part of adaptive thinking.